**Targeted Discovery (data-context-extractor, Iteration Mode, Step 3)**

Targeted Discovery is Step 3 of Iteration Mode in the data-context-extractor skill, part of the data plugin in Anthropic's anthropics/knowledge-work-plugins repository. Iteration Mode improves an existing company-specific data analysis skill. Once the domain needing more context has been identified, this step tells Claude to do three things: use the `~~data warehouse` schema tools (the tools that connect to the company's warehouse) to find tables in that domain, ask the user domain-specific questions, and create `references/[domain].md` using the domain template.